A 3D-printing service exposes a function that queues jobs on its machines. The developer's handler runs the function unless the request is marked as needing approval, so every other case falls through to printing.

Claude Managed Agents (beta) sends each call to a custom tool, one that the client runs, as an `agent.custom_tool_use` event. Its `evaluated_permission` field decides what the client does. `allow` means run it, `ask` means run it only after approval, and any other value means don't run it. In Python:

```python
match event.evaluated_permission:
    case "allow":
        allowed = True
    case "ask":
        allowed = approved_by_user(event.name, event.input)
        # send user.tool_confirmation with the decision here
    case _:
        allowed = False
if allowed:
    result = call_tool(event.name, event.input)
```

`approved_by_user` and `call_tool` are the service's own functions. Both take the event's `name` and `input`: one shows them to the approver, and the other runs the tool.